Anthropic's email-sequence skill, part of the Marketing plugin in the knowledge-work-plugins repository, marks three of its inputs as optional: the number of emails, timing or cadence preferences, and additional context. Additional context can include offers, discounts or incentives, calls to action (CTAs) or landing pages to link to, available content assets, product features to highlight, and competitor differentiators. When the user gives no email count, the skill has Claude recommend one from its sequence type templates.